`doc:` is a keyword in the Anthropic Ruby SDK that adds a description to a field of a structured output model, a class inheriting from `Anthropic::BaseModel` that defines the JSON schema for Claude's response. The description makes the generated schema more informative. It is written on the field declaration after the name and type:

```ruby
optional :reason, String, doc: "why is this number mathematically significant?"
```